**How Claude Code 2.1.354 decides which model version runs**

Claude Code, Anthropic's agentic coding tool, added Claude Opus 5.6 (`claude-opus-5-6`) and Claude Sonnet 5.6 (`claude-sonnet-5-6`) in version 2.1.354. Not every account or region has those models, so the release also changed the rules for choosing a version.

Account access is the first case. On Claude Platform on AWS, Claude Models on Google Cloud (Anthropic managed) and Amazon Bedrock (Mantle), Claude Code was changed to switch to an older Opus or Sonnet when the account lacks the new one. The `enforceAvailableModels` setting also changed: when its list allows the previous default model but not the new one, the previous default is kept, where earlier versions took the first entry.

Region is the second case. On Google Cloud's Agent Platform (Vertex), the 5.6 models use the region set for 5.5, and 5.5 stays if that region lacks them. This rule applies unless `VERTEX_REGION_CLAUDE_5_6_OPUS` or `VERTEX_REGION_CLAUDE_5_6_SONNET` is set.

A third rule covers skills and commands that name only a model family, with `model: opus`, `sonnet` or `haiku`. On Amazon Bedrock, Google Cloud's Agent Platform and Microsoft Foundry, they were changed to use the session's version of that family.

The self-hosted runner needs action from whoever operates it. Its default Opus and Sonnet changed, and without access or quota its sessions can fail, hang or switch model. Both `ANTHROPIC_DEFAULT_OPUS_MODEL` and `ANTHROPIC_DEFAULT_SONNET_MODEL` should be set. A session sent `claude-opus-5-6` by name is not covered by those two variables. If the gateway lacks that model, the operator either adds it or puts this in the runner's settings:

```json
"fallbackModel": ["claude-opus-5-5"]
```